**We shipped our Zoom App a while ago and now want to add a scope for a new feature. I figure people who already authorized the app get the new scope automatically?**

They don't. The zoom-apps-sdk skill in the partner-built Zoom plugin, part of Anthropic's knowledge-work-plugins repository, says users have to re-authorize whenever you add new scopes to a Zoom App.

You add the scope in Zoom Marketplace: open your app, go to the **Scopes** tab, and add the ones required. The skill also warns about what happens when a scope is missing. The capability, meaning the Zoom Apps SDK API that depends on that scope, either fails silently or throws an error, so you may not see any message at all.